`CLAUDE_CODE_AUTO_COMPACT_WINDOW` is the Claude Code environment variable that sets the auto-compact window, meaning how full the context gets before compaction. Its value is a token count of `100000` or more. Values written with a suffix, such as `200k`, require Claude Code v2.1.304 or later. This example writes the count in plain digits:

```bash
export CLAUDE_CODE_AUTO_COMPACT_WINDOW=200000
claude
```